# Why effort results on research tasks do not transfer between Claude models

Effort is the Claude API parameter that determines how much a model thinks, uses tools and verifies its output. Reducing it generally lowers the cost of a task and often shortens it, but the accuracy lost is a property of the task and the model together. Research and reasoning benchmarks show this clearly.

On DeepResearch Bench II, Claude Fable 5.2 changed little at the lower levels. Its rubric score was 54.5% at `low` for $1.49 USD per task and 55.0% at `medium` for $2.16 USD, a difference that is not measurable. At `high` it reached 57.7% for $4.82 USD. Its predecessor, Claude Fable 5.1, scored 60.5% at both `low` and `medium` and 63.0% at `high`.

Those figures also show that a newer version is not always better and cheaper at once. Claude Fable 5.2 cost less per task than Claude Fable 5.1 at every effort level on this benchmark and scored lower. On SWE-bench Pro problems it went the other way: at `high` it solved more and cost more per solved task, as Claude Opus 5 did against Claude Opus 4.8. On the coding benchmarks measured, no upgrade within a family solved fewer tasks.

Claude Opus 5.5 reacted more sharply when moved from `medium` to `low`. It lost 13.3 points on DRACO while its typical task took 84% less time, 3.4 points on HLE for 30% less time, and 14.0 points on internal physics problems for 47% less time. On an internal defect-search benchmark it lost 34 points for about a fifth of the cost, whereas Claude Fable 5.2 lost 4.3 points from `high` to `low` for 37% less.

The DRACO and DeepResearch results involve different models and benchmarks, so they show variation without explaining it. Measure the model you ship.